# Runbook: preflight checks before sending system context to a session

Use this runbook when your service is about to send a `system.message` event in Claude Managed Agents (beta). The event appends system-level context to a session that already exists. Three checks cover the payload, the model, and the session's state.

**1. Payload.** The event looks like this:

```json
{"type": "system.message", "content": [{"type": "text", "text": "..."}]}
```

Count the entries in `content`, which C# and Go spell `Content`. The accepted range is 1 to 1,000 text items.

**2. Model.** Look at the agent's primary model. If it doesn't support mid-conversation system injection, the API rejects the event with the validation error `model_does_not_support_mid_conversation_system`. Leave subagent models out of this check. The API doesn't examine them, because `system.message` lands on the primary thread only.

**3. Session state.** Find out whether the session is idle with a `requires_action` stop reason, which means that tool events are pending and the session is waiting on you. In that state, ordering rules apply:

- Put the `system.message` after a tool result event, inside the same request.
- A request that holds only the `system.message` is rejected until you resolve the pending tool events.
- A request that pairs it with a `user.message` is rejected on the same terms.

**Exception for async tools.** In a session with async tools, the agent calls its tools from scripts that it writes. While idle on `requires_action`, such a session can accept a `user.message` that has the `system.message` placed after it.

If check 3 blocks you and no tool result is ready, hold the context until you have one to send or until the pending events are resolved.